# Zoom AI Services Scribe: The Shape of the API

Zoom AI Services Scribe is Zoom's transcription API. A compact reference for it ships inside the scribe skill of the Zoom plugin, a partner-built Claude plugin kept in Anthropic's knowledge-work-plugins repository on GitHub. That reference sets the base URL at `https://api.zoom.us/v2` and names two canonical Zoom sources. One is the OpenAPI JSON at https://developers.zoom.us/api-hub/ai-services/methods/endpoints.json, and the other is the docs overview at https://developers.zoom.us/docs/ai-services/scribe/.

Six endpoints make up the API, and they fall into two groups. A single endpoint handles synchronous transcription. The other five manage batch jobs and share the path `/aiservices/scribe/jobs`. Each endpoint has an operation ID, the name that identifies it in the OpenAPI definition.

| Purpose | Method and path | Operation ID |
|---|---|---|
| Synchronous transcription | `POST /aiservices/scribe/transcribe` | `createFastAsr` |
| Submit a batch job | `POST /aiservices/scribe/jobs` | `submitBatchAsr` |
| List batch jobs | `GET /aiservices/scribe/jobs` | `listBatchJobs` |
| Get a job's status | `GET /aiservices/scribe/jobs/{jobId}` | `getBatchJobStatus` |
| Cancel a job | `DELETE /aiservices/scribe/jobs/{jobId}` | `cancelBatchJob` |
| List a job's files | `GET /aiservices/scribe/jobs/{jobId}/files` | `listBatchJobFiles` |

Two paths serve more than one operation, and the HTTP method decides which runs. On `/aiservices/scribe/jobs`, POST submits and GET lists. On `/aiservices/scribe/jobs/{jobId}`, GET reads the status and DELETE cancels.

The plugin's reference also records constraints that it observed in Zoom's material. The audio and media formats that Zoom's docs call out are `WAV`, `MP3`, `M4A` and `MP4`. For batch jobs, the OpenAPI description gives the rate limit label `LIGHT`.